A recipe app has a cooking companion that chats while someone makes dinner. Quick back-and-forth questions reuse the stored instructions, but after the cook leaves a stew simmering for twenty minutes, the next question does not. The developer suspects a bug in his code.

The explanation is the time-to-live (TTL), the lifetime of a cache entry in Claude API prompt caching. An entry created with `cache_control: { type: "ephemeral" }` and no `ttl` field has a default TTL of 5 minutes, and a twenty-minute pause is well past that.

His TypeScript SDK request marks the system prompt like this, with `cookingGuide` holding the instructions:

```typescript
system: [
  {
    type: "text",
    text: cookingGuide,
    cache_control: { type: "ephemeral" }, // default TTL is 5 minutes
  },
],
```

For longer pauses, he can request a 1-hour TTL with `cache_control: { type: "ephemeral", ttl: "1h" }`.